**Usage credits and Claude Code scheduled tasks**

Usage credits let an organization keep running Claude Code cloud scheduled tasks (formerly routines, in research preview) on metered overage after a task hits the subscription usage limit. Without usage credits, additional runs are rejected until the usage window resets. Turn them on at claude.ai/settings/usage. On Team and Enterprise plans, an admin turns them on for the organization at claude.ai/admin-settings/usage. The hourly limits on starting runs are separate and have no overage.